**Q: If I remember correctly, the Claude model behind Microsoft's Researcher agent at launch was Opus 4.1, and you had to opt in before you could use it. Do I have that right?**

Yes, on both points. As of the launch on September 24, 2025, Researcher, Microsoft's reasoning agent in Microsoft 365 Copilot, could be powered by Anthropic's Claude Opus 4.1. Users could select it as their preferred model for in-depth work once they had opted in. That opt-in ran through Microsoft's Frontier Program and was open to customers licensed for Microsoft 365 Copilot.